An agency maintains chat assistants for a dozen clients, among them a museum audio guide and a car-rental help desk. Each was built on whichever Claude model was new at the time. The developer tracks how long each model will stay usable on a hand-kept wiki table that nobody has updated in months.

Claude Platform keeps this information in one place. The "Model deprecations" page lists the lifecycle status and retirement commitments for every Claude model:

https://platform.claude.com/docs/en/about-claude/model-deprecations

The developer can check each client's model against that page. The museum guide, for example, runs on Claude Opus 4.8, released May 28, 2026. Its status is Active (legacy), and its retirement is not sooner than May 28, 2027. Claude Opus 4.8 is still available, though migrating to Claude Opus 5.6, the current Opus model, is worth considering.